**Writing a token-rotation script in PHP for repos mounted on Managed Agents sessions. The update call takes the session ID first, like `list` does, right?**

It doesn't. With Claude Managed Agents in the Anthropic PHP SDK, `$client->beta->sessions->resources->list($session->id)` takes the session ID positionally, but `update` targets one resource. Its positional argument is the ID of the mounted repository resource, and the session ID follows as the named argument `sessionID`. The replacement GitHub token goes in `authorizationToken`:

```php
$client->beta->sessions->resources->update(
    $repoResourceId,
    sessionID: $session->id,
    authorizationToken: 'ghp_your_new_github_token',
);
```

This beta call changes the token on the existing session. Get `$repoResourceId` from the `data` array that the `list` call returns, choosing the entry for the repository.